**`default_config.permission_policy` for console-created agents**

`default_config.permission_policy` reports the permission policy that a toolset holds in Claude Managed Agents on Amazon Bedrock (beta), and it appears in the response when you create or update an agent. It matters for agents built in the Amazon Bedrock console too. The console applies values of its own, so such an agent may not match the API defaults, and you should read it back. Java and PHP spell the path `defaultConfig.permissionPolicy`, while C# and Go use `DefaultConfig.PermissionPolicy`.